**Retiring an old Slack workspace: can I disconnect it from Claude Tag with a script?**

*Read-only mode is on, so I assume the API is the sanctioned route.*

Not for this change. Disconnecting a Slack workspace is refused in claude.ai while Claude Tag read-only mode is on, and the Claude Tag API (beta, Claude Enterprise organizations only) can't perform it either. It is one example of a refused change that has no endpoint. An organization owner must first turn off **API / Terraform read-only mode** on the **Advanced** tab of Claude Tag's **Slack** page in claude.ai. After the workspace is disconnected, ask an owner to turn the mode on again, because it refuses nothing while it is off.